Memories in the Claude Memory Stores beta API are nested under a memory store, so their collection path includes the store's ID. Two endpoints use that path:

```
POST /v1/memory_stores/{memory_store_id}/memories
GET  /v1/memory_stores/{memory_store_id}/memories
```

The POST endpoint creates a memory, and the GET endpoint lists memories.